Position bias is a risk when an LLM judge (a model used as grader) does pairwise comparison in a Claude Platform eval, choosing between two responses shown as A and B. It refers to the order of presentation influencing the verdict. Two countermeasures apply: randomise the A/B order for each case, or score both orders and average the results.